**Finding the continuation token in an MCP response**

To fetch more of a list, a Model Context Protocol (MCP) client first has to locate the continuation token in the server's reply. It is not at the top level beside `jsonrpc` and `id`. In the example below, from specification version 2026-07-28, it sits inside `result`, next to the `resources` array that holds the current page:

```json
{"jsonrpc": "2.0", "id": "123", "result": {"resultType": "complete", "resources": [...], "nextCursor": "eyJwYWdlIjogM30=", "ttlMs": 300000, "cacheScope": "public"}}
```

The field carrying the value `"eyJwYWdlIjogM30="` is `nextCursor`.